When the goal is a written brief with citations on a crypto subject, the Blockworks plugin in the Claude plugin marketplace has a command for that purpose. The subject can be an asset, a protocol or a topic, and the research behind the brief draws on Blockworks data. The command that does both steps, the research and the writing of the cited brief, is `/research`.